**How a commerce-agents shopping turn comes to an end**

In the anthropics/commerce-agents shopping agent on the Messages API, the written reply comes last: the components and chips precede it, and the final round of the turn supplies the text. (The separate loop for a model before 5.5 closes the turn on its chips instead.) Tool use does not continue indefinitely, because once a set number of rounds has passed, the closing round is run with no tools. In `shopping_agent_runtime`, that number is `max_tool_iterations`.